To save time, a developer of a recipe-planning app on Claude Platform reused the app's everyday key to look at flagged messages. Each message comes back 404, which makes it seem as though none of them exist.

The credential is the problem. On Claude Platform, a Developer API key returns a 404 error for Safety Cases API message reads, the requests that read a flagged message, so every read made with it fails. These reads take an access token for flagged messages instead.

The developer should send that access token, and clear the two environment variables if they hold other credentials, such as the app's Developer API key:

```bash
unset ANTHROPIC_API_KEY
unset ANTHROPIC_AUTH_TOKEN
```

If all reads still return 404, check them against the limits on message reads and try later.